Claude Sonnet 5.6 has thinking permanently enabled. Anthropic's changelog announcement put it this way: "Thinking is now always on in Sonnet 5.6." The statement named Sonnet 5.6 only, and it appeared with the Claude Platform notes, where the model is identified as `claude-sonnet-5-6` and where its thinking summaries no longer stream.